**I set my Claude Code `SubagentStart` matcher to `my-plugin:db-agent`. That's an exact match on the agent, right?**

Not quite. For `SubagentStart` and `SubagentStop` hooks, which fire when a subagent begins and completes, the matcher value depends on where the agent comes from. Project-level and user-level subagents are matched by the `name` in their frontmatter. Subagents that come from a plugin are matched by their plugin-scoped identifier, such as `my-plugin:db-agent`.

The scoped form has a colon in it, and that makes Claude Code treat the matcher as an unanchored regular expression rather than a fixed name. To target that one agent and nothing else, add `^` at the start and `$` at the end:

```text
^my-plugin:db-agent$
```